**Blocking a family, a version line, or one deployment**

How much gets disabled in Claude Desktop on 3P (third-party) depends on the string an administrator writes. To remove a full family, write `opus`, `sonnet`, `haiku`, or `fable`. To remove all Opus 5.x versions, write `claude-opus-5`. To remove one version whatever its date or provider prefix, write an ID such as `claude-opus-5-5`. Other text must equal a model or deployment name exactly. Custom-named deployments are also caught through `behavesAs`, the model-list attribute stating which Claude model they serve. These strings go in the `deniedModels` array, supported since version 20.10192.0.

```json
{"deniedModels": ["claude-opus-5"]}
```